**Q: I've been treating `org_deletion_requested` as "the org is gone." Is that the correct reading, and what other lifecycle events exist?**

That reads too much into it. In the Claude Compliance API, `org_deletion_requested` records that deletion of an organization was requested. A different type, `org_deleted_via_bulk`, records that an organization was deleted via a bulk operation. At the other end of the lifecycle, `org_creation_blocked` records that organization creation was blocked.

The three can be pulled from the activity feed in one call:

```
GET /v1/compliance/activities?activity_types[]=org_creation_blocked&activity_types[]=org_deletion_requested&activity_types[]=org_deleted_via_bulk
```